**Q: Sydney is our main AWS region, so surely it's the Australian one that supports direct single-region Claude calls on Bedrock?**

No, that's Melbourne. For the Messages API on Claude in Amazon Bedrock (`bedrock-mantle`), the "In-region only" mark, which means direct routing to one region without an inference profile, appears on just two Asia Pacific regions: Tokyo (`ap-northeast-1`) and Melbourne (`ap-southeast-4`).

Sydney (`ap-southeast-2`) lists Global and AU, and Osaka (`ap-northeast-3`) lists Global and JP. AU and JP are inference profiles, which route across multiple regions within a geography. Seoul, Mumbai, Hyderabad, Singapore and Jakarta each list Global alone, the type that routes dynamically across all available regions.